**Keeping track of a YouTube channel's competitors**

Explicit approval is the condition under which the vidIQ plugin for Claude will carry out follow/unfollow changes; it can also simply propose such changes. This is one part of a wider job done for an authorized YouTube channel, which covers auditing its competitor watchlist, picking out direct competitors and format references, and finding emerging channels. The vidIQ component responsible for all of it is `vidiq-competitor-watchlist`.